A contributor opens a pull request whose title contains an HTML tag in angle brackets. The web developer who maintains the team's status page asks how such a title is handled when it is copied into the page.

The project-artifact skill, which belongs to a Claude Code plugin in anthropics/claude-plugins-official and publishes the page as a single HTML file, treats any value derived from a branch name or PR title as untrusted markup. It gives a rule for each place the value can appear. Inside the `artifact-state` JSON, the block that records PR state for the next refresh, every `<` is written as `\u003c`. In visible table cells, the values are entity-encoded. The skill's `SKILL.md` covers this under "Freshness and trust".